**Can this Claude model continue a paused turn?**

Whether a Claude API response can pause and finish in a later request depends on the model. With Haiku, the answer is yes for `claude-haiku-5-5`. The Sonnet IDs that qualify are `claude-sonnet-5`, `claude-sonnet-5-5` and `claude-sonnet-5-6`. For Opus, they are `claude-opus-4-8`, `claude-opus-5`, `claude-opus-5-5` and `claude-opus-5-6`. Mythos is covered by `claude-mythos-5`, `claude-mythos-5-1` and `claude-mythos-5-2`, and Fable by `claude-fable-5`, `claude-fable-5-1` and `claude-fable-5-2`. Together these are the supported models of Resumable Messages, which is in beta.